# Design note: Claude Code telemetry after the May 2026 releases

**Context.** Our organization collects Claude Code data through OpenTelemetry (OTel), exported to an OTLP endpoint. Four changes between versions 2.1.128 and 2.1.136 affect what arrives there and how we interpret it.

**Separation of CLI and application telemetry.** Version 2.1.128 (May 4, 2026) ended the inheritance of `OTEL_*` environment variables by subprocesses. Bash commands, hooks, MCP servers and LSP servers were all covered. An instrumented application that Claude ran through the Bash tool stopped picking up the CLI's own OTLP endpoint. Decision: applications under test configure their own export.

**Pull request counts.** The metric `claude_code.pull_request.count` widened in 2.1.129 (May 6, 2026). It had counted pull and merge requests created by shell commands, and from that version it also counted those created through MCP tools. Decision: mark the upgrade on dashboards, because a rise at that point may reflect the broader definition and not more activity.

**Survey responses.** Version 2.1.136 (May 8, 2026) added `CLAUDE_CODE_ENABLE_FEEDBACK_SURVEY_FOR_OTEL`. It re-enabled the session quality survey for enterprises that capture the responses through OpenTelemetry. Decision: set it for the teams whose survey answers we want to collect.

**Correlating local logs.** Since 2.1.132 (May 6, 2026), the Bash tool's subprocess environment has included `CLAUDE_CODE_SESSION_ID`, equal to the `session_id` that hooks receive. Decision: build scripts print this value so that their logs line up with hook records for the same session.

**Minimum version.** All four changes are present from 2.1.136.